**`caller` in Claude Messages API browser tool use blocks**

`caller` is a field of type `ToolUseCaller` on the browser tool use blocks of the Claude Messages API, the objects that represent calls to browser tools such as `left_click` or `list_tabs`. It indicates which party invoked the tool call. There are two possibilities: the model made the call directly, or a server tool made it on the model's behalf.

```
caller: ToolUseCaller
```